To clear an archive quickly, a sports statistics site submits many huge background jobs to Claude at once and checks on them in a tight loop. The developer believed that background work had no rate limits. Instead the calls hit limits, and more requests than usual expire.

The Message Batches API, which processes Messages requests asynchronously, is rate limited in two ways. Limits apply to the Batches API HTTP requests themselves, and also to the number of requests within a batch that are waiting to be processed. Separately, processing might be slowed down based on current demand and on the site's own request volume. When that happens, more requests might expire after 24 hours.

The developer should check the Message Batches API rate limits, keep both HTTP calls and waiting requests within them, and handle expired requests in the pipeline.